Mei, an intern on a web team, has reworked half of her pull request after a conversation with her mentor. She wants Claude to look at it again and tries asking inside one of the old comment threads on a line of code.

Her repository uses Code Review, the managed service that a Claude organization turns on so that Claude reviews its GitHub pull requests. To request a new review, she posts this text:

```text
@claude review
```

Placement matters: `@claude review` should be a top-level pull request comment, so Mei posts it on the pull request itself and not in a thread attached to a line. Claude delivers a review's findings as inline comments, a summary in the review body, and the **Claude Code Review** check run.